# Worked Example: A New Repository with Claude Code 2.1.277

A developer creates a repository, writes an AGENTS.md file with project instructions, makes one commit and starts Claude Code 2.1.277 by running `claude`.

**Project instructions.** The project has no CLAUDE.md, so Claude Code reads AGENTS.md instead. Support for this arrived in 2.1.277, and the developer could change it under "Project instructions" in `/config`.

**A pasted prompt.** The developer pastes a task description that happens to contain invisible Unicode formatting and tag characters. Claude Code strips them and shows the cleaned prompt for review before anything is sent.

**A link in the task.** The description points to a claude.ai artifact. The Artifact tool is available in this session, so Claude reads the link with it rather than with WebFetch. That preference holds when the Artifact tool is available.

**A plugin that is already there.** The developer runs `claude plugin install` for a plugin installed earlier, and the marketplace has a newer version. The output says so and names the command for updating:

```bash
claude plugin update
```

**The review.** Running `/ultrareview` in a new repository reviews its first commit in full. In a situation with nothing to review, the message would say which case applies and offer a command that reviews the latest commit. Non-interactive sessions follow an extra rule: there `/ultrareview` refuses when the repository has no base branch or shared history.